A skill, in the Claude apps (claude.ai and the Claude desktop app), is a directory that holds instructions, scripts, and resources. Claude loads that directory dynamically to handle a specific task. Every skill includes a file named `SKILL.md`, which does two jobs: it defines when the skill should be activated, and it sets out the instructions Claude should follow. Skills are offered on Free, Pro, Max, Ultra, Team, and Enterprise plans and require Code execution and file creation to be on.